**I'm pretty new to this and was reading the console.log example in the hookify plugin. I assumed the pattern line is just plain text to search for, so the backslashes in it look like typos to me. Am I right?**

No, the backslashes are meant to be there, because hookify patterns are regular expressions (regex). The example `warn-console-log` rule in the hookify plugin, from the anthropics/claude-plugins-official repository, has this line in its frontmatter:

```yaml
pattern: console\.log\(
```

One backslash escapes the dot and the other escapes the opening parenthesis, so both are treated as ordinary characters. The result is a pattern that matches the literal text `console.log(`, and a match makes the rule show its warning message.